For a quarterly review, a learning and development manager named Adaeze asked how many employees had tried the company's proposal-writing skill in April. Her analyst pulled thirty daily reports and added up the users, so anyone who used the skill on several days was counted several times.

The Claude API's Get Skill Usage endpoint answers this in one range request. It needs a Claude Enterprise plan and an API key with the `read:analytics` scope.

```http
GET /v1/organizations/analytics/skills?starting_date=2026-04-01&ending_date=2026-05-01
```

The start date is inclusive and the end date exclusive. With a single `date`, the number in `distinct_user_count` is the count of distinct users who used the skill that day. In date-range mode it is recomputed as an exact distinct count over the whole window, never summed from per-day values. Only explicit activations of the skill count as use.